**A new user can't sign in with a Claude API key**

Someone setting up Claude Desktop in a third-party deployment for the first time may find a Claude API key unavailable, and Claude Console sign-in unavailable too where a different method is required. Colleagues whose setups are already in use aren't affected, and neither are other providers. The cause is a sign-in restriction in Claude Code's managed settings, such as `forceLoginMethod`, which v6.6395.0 applied to first-time sign-in on 2026-11-17.